**Adding a screenshot after switching tabs**

Bundling an image with the reply to a successful tab switch makes the request invalid. The Claude API writes what Claude sees from structured tab data, and it needs `content` to be exactly one `browser_state` block:

```json
[
  {
    "type": "browser_state",
    "tabs": [
      { "tab_id": "tab-2", "title": "Pricing", "url": "https://example.com/pricing", "active": true }
    ]
  }
]
```

In the browser use tool (`browser_toolset_20260801`), this holds for `switch_tab`, `close_tab`, `list_tabs`, and `new_tab`. The last one additionally requires a single `tab_opened` for the active tab.